Rafael, a backend developer, likes to have Claude work out an approach before changing anything. In VS Code he used to hit a dead end during planning: some commands were simply refused when no automatic check could assess them, with no chance for him to say yes.

Claude Code 2.1.332 changed this for plan mode in the desktop app's Code tab and in VS Code. When no auto mode safety check can judge a command, plan mode now asks for approval instead of refusing.

One condition matters. The change applies to plans entered from Manual or Accept edits mode. Rafael normally works in Accept edits, so he enters plan mode from there. When a command comes up that no safety check can judge, he gets an approval request and decides himself whether the command runs.